**The clinical-note-extract sample note includes negated and hypothetical findings as well as plain positives, right?**

Yes. The made-up pulmonary consult shipped with Anthropic's clinical-note-extract skill contains denied symptoms ("Denies chest pain. Denies hemoptysis."), a past condition ("Prior DVT (2015, completed anticoagulation)") and a relative's condition ("Mother with emphysema"). It also has a diagnosis to exclude ("Rule out alpha-1 antitrypsin deficiency"), a conditional warning ("Monitor for pneumonia given ICS start") and a skipped test ("DLCO not performed — patient unable to tolerate").

Statements like these are what the skill's output is built to describe. Findings are marked on three independent assertion axes: `presence` (present/absent/possible), `temporality` (current/historical/hypothetical) and `experiencer` (patient/family_member/other). When a value is absent, the skill records an explicit null with a reason and does not guess.